A grant-screening nonprofit wants to limit a batch review to $250. The developer enters "250" as the cap, and the review pauses far sooner than expected. The unit is the problem: in Claude Managed Agents (beta), a session budget's amount is expressed in cents. A `max_list_cost.amount` of `"250"` is $2.50, `"500"` is $5, and the intended $250.00 is written `"25000"`. Read the other way, `"25000"` does not mean $25,000. The session budget caps what a session spends, dynamic workflow runs included, and runs pause when the session reaches it. Because this session was created with a budget, the developer can raise the amount to `"25000"`, and the runs that the budget paused resume. Future sessions should carry the right figure at creation, since a budget can't be added to an existing session.